To let an agent work on code from GitHub in a Claude Managed Agents (beta) session, give the session the repository's `url` and an `authorization_token`, neither of which can be omitted. The repository appears at `/workspace/<repo-name>` unless `mount_path` says otherwise, and a branch is chosen through `checkout`. These values form a `resources` entry of type `github_repository` in CreateSession.

```json
{
  "resources": [
    {
      "type": "github_repository",
      "url": "https://github.com/owner/repo",
      "authorization_token": "ghp_...",
      "checkout": { "type": "branch", "name": "main" }
    }
  ]
}
```